CreateMemoryStore and ListMemoryStores are the two operations on the `/v1/memory_stores` path in Claude Managed Agents (beta). `POST /v1/memory_stores` (CreateMemoryStore) makes a new memory store, which is workspace-scoped persistent memory for agents, and takes `name`, `description` and `metadata`. `GET /v1/memory_stores` (ListMemoryStores) lists stores and accepts three parameters: `include_archived`, `created_at_gte` and `created_at_lte`.